**`sandbox.enableWeakerNestedSandbox` in containers**

`sandbox.enableWeakerNestedSandbox` matters when the Claude Code HIPAA settings example runs in a container that lacks the privileges the sandbox needs, such as a dev container. While the key is `false`, every sandboxed command there fails with a `bwrap` error about mounting `/proc`, and `allowUnsandboxedCommands: false` leaves no fallback. Claude Code usually still starts, so the thing to check is a command rather than the startup. Those containers should get a copy with the key set to `true`, deployed after reading what the weaker mode gives up.